**Build Verification hook pattern**

Build Verification, from the hook patterns reference of Anthropic's plugin-dev plugin for Claude Code, is a prompt-based hook on the Stop event with matcher "*". Its prompt checks whether the Write or Edit tools were used. If they were, it verifies that the project was built (npm run build, cargo build, etc.), and if no build happened it blocks and requests one. The pattern is meant to catch build errors before committing or stopping work.

```json
{
  "Stop": [
    {
      "matcher": "*",
      "hooks": [
        {
          "type": "prompt",
          "prompt": "Check if code was modified. If Write/Edit tools were used, verify the project was built (npm run build, cargo build, etc). If not built, block and request build."
        }
      ]
    }
  ]
}
```